Planning an authorization flow for the Claude Platform OAuth beta raises two checks. Any authorization request, whatever its purpose, needs a challenge that uses `S256`; a missing challenge yields `invalid_request`. A request for Linked billing, in which a customer links its Claude organization for billing, must also have its parameters sent from your back end to `auth.claude.com` ahead of the browser redirect. The universal rule is PKCE (RFC 7636), and the Linked billing rule is pushed authorization requests (RFC 9126).